Gambit Robotics is a company that uses Claude to power an AI kitchen device for home cooks. According to Anthropic's case study "Gambit Robotics builds a real-time sous-chef with Claude," the device guides a cook through any recipe in real time. It combines three kinds of input and output, namely a camera, thermal sensors and voice, and it delivers step-by-step coaching while the person is cooking.